**`screenshot` is not needed after every call**

`screenshot` is one of three observation members, alongside `read_page` and `get_page_text`, in the Claude API's browser use tool (`browser_toolset_20260801`). Supported models such as `claude-opus-5-6` typically finish a batch of calls with one of them, so your executor has no obligation to capture the page after each action. An application may still volunteer a fresh screenshot or accessibility tree as an extra content block to avoid a round trip. That block goes on the last result of the batch that isn't a tab-management call, since those results must be exactly one `browser_state` block.